**Budgeting for screenshots and photos after a vision upgrade**

About 2.5 times as many tokens: that is what a 2,000×1,500 image uses on Claude Sonnet 5.6 relative to Claude Haiku 4.5, Claude Sonnet 4, Claude Sonnet 4.5 or Claude Sonnet 4.6. Workloads that send many large pictures should expect the added cost. Those older models capped an image at 1,568 pixels along its longer side and at 1,568 visual tokens. Claude Sonnet 5.6 allows 2,576 pixels and 4,784 visual tokens, and these raised per-image limits explain the increase.